A total of 256 is the sum to keep in mind for one fully loaded self-hosted Claude Managed Agents server: 128 dynamic workflow agents added to 128 other turns. Dynamic workflows are the beta feature, on by default, in which an agent writes a script that starts many agents while the server runs it in the background. The total applies to each server individually, and it depends on one condition, namely that the setting `scheduler.max_concurrent_turns` still has its default value.